Raising the default spend limit for everyone on a seat tier is a task for claude.ai settings, even when an Enterprise Admin API key with `write:spend_limits` is at hand. The same holds for a group's default and for the default of the whole Claude Enterprise organization. In the Spend Limits API, setting a limit with `POST /v1/organizations/spend_limits` reaches individual members only. Passing the ID of one of those broader rows to `DELETE /v1/organizations/spend_limits/{spend_limit_id}` will not remove it either, since that endpoint deletes per-user overrides alone.